An hour into planning with a wedding assistant, a couple picks a venue whose website the agent cannot open. The developer's workaround is to discard the conversation and begin a new one with a longer site list.

Starting over is unnecessary. In Claude Managed Agents (beta, header `managed-agents-2026-04-01`), the domain lists on `web_search` and `web_fetch` can change after a session is created. The developer waits until the session is idle, then updates the session's tools with the venue's host added to `allowed_domains`. The revised list governs the rest of that session.

If the session is multiagent, meaning several agents work in separate threads, each thread switches to the new lists on its next turn. One exception applies: agents listed in the `predefined_agents` list of `subagents` keep their own lists, which the update does not alter.